**`ZoomCCService` and the other service protocols**

`ZoomCCService` is the first of the service protocols that the Zoom plugin's iOS reference map lists for the Zoom Contact Center iOS SDK. It is followed by `ZoomCCChatService`, `ZoomCCVideoService` and `ZoomCCScheduledCallbackService`. The map is a file in the contact-center skill of the Zoom plugin, a partner-built Claude plugin for planning, building and debugging Zoom integrations in Anthropic's knowledge-work-plugins repository. Its "Service Protocols" heading is separate from its "Delegate Protocols" heading.

```
ZoomCCService
ZoomCCChatService
ZoomCCVideoService
ZoomCCScheduledCallbackService
```